Tomasz administers developer tools for a retailer with dozens of repositories. One holds the checkout service and another holds small internal scripts, and he does not want both to receive the same amount of automated scrutiny.

Code Review, the Claude Code feature that reviews pull requests, lets admins set a review level for each repository. As of its general availability on October 15, 2026, there are three levels: Quick, Standard and Deep, with Standard as the default. The choice exists so that routine codebases get a quick pass and the most critical ones get a deep review. Tomasz can pick Deep for checkout, Quick for the scripts, and leave the rest on Standard. Anthropic says every level delivers high-quality reviews, so by its account Quick is still a high-quality review.